**Receiving MCP events as HTTP POSTs**

An agent host may want a server to send each upstream occurrence, such as a new incident, to an HTTP endpoint at the time it happens. The endpoint then gets a JSON POST per event, with five body fields: the event's identifier (`eventId`), its type (`name`), when it happened (`timestamp`), the payload (`data`) and a resume position (`cursor`). This arrangement is the webhook mode of the MCP Events Extension, defined in SEP-3415. That proposal dates from 2026-10-05 and has Final status, so it records the design as accepted, and the current MCP specification governs later changes.

```
POST https://proxy.example.com/hooks/client123
Content-Type: application/json
```